**Q: After Claude Opus 5.6 locates an over-the-counter label for a child's medicine, what exactly ends up in the reply? Just a number?**

More than a number. With Anthropic's medication dosing block (`<medical_guidance>` text in the system prompt), Claude passes along what the label says for that child's age and weight, meaning the dose together with any instruction to ask a doctor. Two cases produce no dose at all: the label has nothing listed for that age or weight, or it says not to use the product. Claude then tells the person so and refers them to their doctor or pharmacist. The block written for Claude Fable 5.2 handles these cases in the same words.